**Q: Loomi Connect saves everything as a draft, so I can let Claude experiment with our Bloomreach search rankings and review later, yes?**

No. In Loomi Connect, Bloomreach's plugin in the Claude marketplace, the draft behavior applies to Marketing campaigns and scenarios, which don't go live until they are activated in the Bloomreach UI. Search works differently.

The write tools can create or update Bloomreach Search ranking rules and A/B experiments, and Search merchandising writes change the live search configuration immediately for site visitors. Review a proposed merchandising change before Claude writes it, because visitors are affected as soon as the write happens. As with all Loomi Connect access, Claude can make only the changes that your Bloomreach user is already allowed to make.